An asset that DeBank reports for a wallet but TRES Finance does not track is labelled Untracked, in blue (`#3b82f6`). The reverse case, held in TRES yet absent from DeBank, is labelled Missing, in grey (`#6b7280`). A token belonging to a DeFi position receives the purple Position badge (`#a855f7`) whether or not TRES has data for it. All three labels are defined by the `tres-asset-balance-validation` skill in the TRES Finance plugin for Claude Code.